Two IDs on a self-hosted Claude Managed Agents work item are easy to swap. The top-level `work.id` identifies the work item, whereas the nested `work.data.id` identifies the session. An orchestrator starting a container for that session injects the nested one as `ANTHROPIC_SESSION_ID` and the top-level one as `ANTHROPIC_WORK_ID`. A third field, `work.environment_id`, becomes `ANTHROPIC_ENVIRONMENT_ID`. The base URL isn't read from the item at all; the orchestrator passes `ANTHROPIC_BASE_URL` through.